**Question:** I'm writing an internal proposal to add Sign in with Claude to our product. What status should I put down for it, and which terms cover it?

**Answer:** List it as a Beta Service, meaning prerelease software. Anthropic provides it under your agreement with Anthropic, such as the Commercial Terms of Service (https://www.anthropic.com/legal/commercial-terms), and under the Service Specific Terms (https://www.anthropic.com/legal/service-specific-terms). Your proposal should carry two warnings. The endpoints, parameters and behavior of signing in with Claude can all change during the beta, so integration code written now may need updating. And the service might not be suitable for production use.